A chief of staff at a manufacturing company asks three things about the Claude rollout: how many seats are assigned, how many invitations are still open, and how adoption is trending. The administrator has been tracking these by hand.

Each daily entry from the Get Activity Summaries endpoint (`GET /v1/organizations/analytics/summaries`), in the Claude API's beta organization analytics, carries fields for all three. `assigned_seat_count` and `pending_invite_count` cover seats and invites. Activity appears in `daily_active_user_count`, `weekly_active_user_count` and `monthly_active_user_count`, and adoption in `daily_adoption_rate`, `weekly_adoption_rate` and `monthly_adoption_rate`. Entries also include the timestamps `starting_at` and `ending_at`.

The administrator should leave off the `rbac_group_id` group filter, because filtered rows return null for org-wide seat and invite fields and the adoption rates derived from them. The endpoint needs a Claude Enterprise plan and a `read:analytics` key.